**What happens to sessions and files after a user removes a project**

Sessions gone, files no longer returned, and the project itself absent from Compliance API results: for a Claude Enterprise organization, that is the outcome when a user deletes a claude.ai project in the new projects experience, the kind with `is_coordinated` set to `true`. A classic project behaves differently under the same user action. It keeps its place in the list, and the deletion shows up as a value in `deleted_at`.